Asked during setup for a list of the AI systems her company runs, Noor, a deputy general counsel, admits nobody keeps one. She half expects a polite reassurance. The cold-start-interview skill in the ai-governance-legal plugin, from Anthropic's claude-for-legal repository, tells Claude to do otherwise: call out explicitly what is missing and what risk it creates, and "Don't soften it."

The list she lacks is a model inventory, a register of the AI in use. For that gap the skill's wording is: "You don't have a register of what AI you're running. That means you can't do a systematic impact assessment review and you can't respond quickly to an incident. That's the first thing to fix." Noor leaves the interview with the two consequences named and the inventory at the top of her list.